Priya runs engineering at a small furniture retailer, and she comes to her first session on a shopping assistant with traffic forecasts, a monthly budget and an opinion about which model size to use. She types `/scaffold-commerce-agent`, a command of the commerce-builder plugin for Claude Code (GitHub repository `anthropics/commerce-agents`), and the interview never raises any of those three topics.

The omission is deliberate. The command tells Claude: "Do not ask about scale, cost, or model tier; the config defaults hold until evals say otherwise." The interview covers matters such as the role, the language, where the agent runs, the backend systems, identity and the first set of flows. Priya's agent starts on the defaults of its config, and the results of evals, the test cases run against the agent, are what would justify changing them. The plugin's `/author-commerce-evals` command builds that suite.